**Q: We keep losing track of unfinished work between rotations. How does Claude's handoff skill list it, and can I tell what's left over from last time?**

The `oncall-handoff` skill in Anthropic's claude-tag-oncall plugin uses an Open items list, one line per item, most urgent first:

```
- <item> — <next step, imperative> — <who, plain-text name/team> — <thread link>
```

The link points to the Slack thread where the item was handled, plus the incident channel when one exists. Items brought over from an earlier report are marked "(carried, still open)" or "(carried, dormant — unchanged since `<date>`)", so leftovers are visible at a glance. When there is no previous report, the template has Claude omit those markers and add no meta lines.